**Acting on each piece of a reply, then on its end, in blocking Java code**

A command-line program may want to show progress while Claude answers and then print a final line when the answer is over. Waiting on the whole response would rule out the progress display. Streaming in the Anthropic Java SDK covers both needs: per-chunk work goes inside a `forEach`, and closing work goes on the line after it, which runs once no chunks remain. The call that starts the stream is `client.messages().createStreaming(params)`, opened with try-with-resources.

```java
AnthropicClient client = AnthropicOkHttpClient.fromEnv();
MessageCreateParams params = MessageCreateParams.builder()
    .maxTokens(1024L)
    .addUserMessage("Hello, Claude")
    .model(Model.CLAUDE_OPUS_5_6)
    .build();

try (StreamResponse<RawMessageStreamEvent> streamResponse = client.messages().createStreaming(params)) {
    streamResponse.stream().forEach(chunk -> System.out.println(chunk));
    System.out.println("Finished");
}
```